**Still on yesterday's model**

Renata, a grant writer at a nonprofit on Claude Enterprise, switched to Opus yesterday for a complicated, multi-step budget restructuring. This morning she notices that her quick thank-you notes to donors are also running on Opus.

The model selector remembers a user's last choice unless the admin has turned on Always start with the default model. Renata's admin hasn't, so her selection carried over. The selector is visible in the interface, and she should check it before starting a task.

Anthropic's guidance for Enterprise users is that Sonnet handles most everyday tasks well, while Opus is for complex, multi-step work such as coding. Her organization has a default model set for new conversations, but she can still pick a different one, ideally at the start of a task. For the donor notes, she selects Sonnet.